**Bringing employees' personal Claude accounts into one workspace**

A company rolling out Claude Enterprise may find that staff already have Free, Pro, or Max accounts under their work email addresses. An admin who wants to find those accounts and move them into the Enterprise workspace from day one, while letting people keep their work, uses domain claiming. The company domain has to be verified, and the organization has to be on an Enterprise plan, since no other plan offers the feature. Buying through Anthropic or through the AWS Marketplace makes no difference to how it works.